**Q: I keep seeing the word "listeners" in the email-agent demo from Anthropic's claude-agent-sdk-demos repository. What are they?**

A listener is an event-driven script. It monitors for one specific kind of event, such as an incoming email, and executes custom logic when the conditions you wrote are met. In the email-agent demo, you define each one as a TypeScript file that exports a configuration and a handler function. The configuration names the event to watch, and the handler holds the logic that runs when the event occurs. For example, a listener can watch for new mail, check whether the subject contains "urgent", and show you a notification only when it does.